**I'm going to livestream a coding session with Claude Code next week. Can I keep my email address and company name off the screen?**

Use the `IS_DEMO` environment variable. Claude Code 2.1.0, released January 7, 2026, added it to hide your email and organization from the UI, and named streaming or recording sessions as the situations it is useful for. Set it in the environment where you run Claude Code for the stream. Its stated scope was those two items, email and organization, as shown in Claude Code's interface. The name is just `IS_DEMO`, with no `CLAUDE_CODE_` prefix, and it needs version 2.1.0 or later.